**Q: Getting `ENOTFOUND` from a Claude Code cloud scheduled task when it calls our internal API host. Default environment. Why?**

The host is probably blocked by the network policy. The **Default** cloud environment uses **Limited** network access with **Allow package managers** checked, which lets runs reach the default allowlist. A request to a blocked host fails with an error such as a `403` or `ENOTFOUND`.

On an environment of your own, you can add the host under **Allowed domains** in the environment's settings. One exception: if your organization has the unified HIPAA configuration applied, the default allowlist doesn't apply, and network access follows a separate procedure. Cloud scheduled tasks in Claude Code are in research preview.